**How do I tell Claude that the wait ran out and nothing finished?**

Answer the `wait` call with a `tool_result` that says so. Anthropic's async tool loop tutorial for the Claude Messages API picks among three texts in Python:

```python
if late_results:
    wait_answer = "A result arrived."
elif running:
    wait_answer = f"No news. The wait ended after {held_seconds} seconds."
else:
    wait_answer = "No call is running."
```

Your situation is the middle branch: `running` still holds background calls, and `held_seconds` is how long the loop held the wait. The first branch applies when late results, the final results of background calls, are ready.

Order matters here. The loop starts every new call in the response before it answers a wait call, so work that just started counts as running.